**We review about 400 vendor manuals every quarter, and I'd like an agent to handle it. Which Claude Managed Agents feature is meant for jobs that size?**

Look at dynamic workflows. Claude Managed Agents offers them for work on the scale of hundreds of documents or many sources, which describes your quarterly review. With a dynamic workflow, the agent runs many agents in phases, and the whole thing executes as a background workflow run.

You enable the feature in the agent's `multiagent` configuration:

```
multiagent: {type: "multiagent_20261001", workflows: {type: "enabled"}}
```

Pair that setting with a line in the agent's system prompt that says when to start a run. The agent writes the workflow itself, and you can read what it wrote.